Before a newsroom's data assistant can ship, the backlog says someone must build a place to run analysis code, integrate a search service and write a page downloader. The one developer assigned would rather host none of them.

Web search, a code sandbox and web fetch are the cases for server-executed tools on the Claude API: `web_search`, `code_execution` and `web_fetch`. The developer enables them in the request and Anthropic handles execution. The application reads results instead of producing them and never constructs a `tool_result` block for these tools. The response's `server_tool_use` blocks show what ran and what came back.

Two cases still need the app's involvement. On `stop_reason: "pause_turn"` it re-sends the conversation, including the paused response. When Claude calls a client tool in the same group of parallel calls, the app returns that tool's result first, and the API then runs the server tool.